**How MCP clients spot a response from the wrong authorization server**

When several identity providers coexist, a Model Context Protocol (MCP) client needs a way to tell which authorization server actually produced a response, or an attacker could pass off one server's response as another's. That trick is called a mix-up attack. Tying the response to a specific server identity lets the client refuse anything from an issuer it did not expect. The tie is the `iss` (issuer) parameter from RFC 9207, and SEP-2468 (created 2026-03-25, status Final) recommends sending it and requires validating it.